To review an organization's connector request blocks from Go, request a page of them from GET /v1/organizations/connector_request_blocks, or append a directory connector ID (GET /v1/organizations/connector_request_blocks/{directory_connector_id}) to retrieve just one. Both results are built on the `anthropic.BetaConnectorRequestBlock` type. These beta reads appear in the Anthropic Go SDK as `ConnectorRequestBlocks.List` and `ConnectorRequestBlocks.Get`:

```go
client.Beta.Organization.ConnectorRequestBlocks.List(ctx context.Context, params anthropic.BetaOrganizationConnectorRequestBlockListParams) (*pagination.PageCursor[anthropic.BetaConnectorRequestBlock], error)
client.Beta.Organization.ConnectorRequestBlocks.Get(ctx context.Context, directoryConnectorID string, params anthropic.BetaOrganizationConnectorRequestBlockGetParams) (*anthropic.BetaConnectorRequestBlock, error)
```